**Q: My company has a BAA with Anthropic plus the old zero data retention deal. I figured I'd just tell the Verification Portal our existing org has no health data and move on to Enterprise Frontier Safeguards. Fine?**

No, hold off. For Claude Models on Google Cloud (Anthropic managed), a company that has both a Business Associate Agreement (BAA) with Anthropic and Legacy Zero Data Retention (ZDR) should run Enterprise Frontier Safeguards (EFS), a beta feature, in a new organization. Do not confirm that the current organization is free of protected health information (PHI). That applies to both routes for giving the confirmation: the Verification Portal and your Anthropic account team. The combination of the two arrangements is what triggers this rule, since a BAA alone doesn't block EFS on this platform.